**Removing a cloud session from wherever you are viewing it**

You can get rid of a Claude Code cloud session whether you are browsing the sidebar at claude.ai/code, working inside the session, or looking through your archived sessions. For a sidebar entry or an archived entry, hovering over it gives you its **⋯** menu. For a session you have open, the **⋯** menu is next to its title. All three menus offer the same command, **Delete**, and choosing it is permanent: a deleted session cannot be brought back.